A label such as "per the Addepar export" marks a figure that came from a file the advisor supplied rather than from a live read of the platform. The distinction is kept in the brief's Sources list too, where the platform's entry continues to report the outcome of its own read. In other respects an exported figure is handled like any platform figure, passing through the four-case ordering, the same-fund name test and the comparison by as-of date. That treatment is prescribed by alts-brief, the alternative-investments skill in Anthropic's Claude for Financial Advisors plugin.